`/.well-known/oauth-protected-resource` is the MCP server's document in split metadata, the Claude Enterprise method that puts MCP tunnel hostnames into OAuth metadata. Point its `authorization_servers` at the same tunnel hostname used in the authorization server's document. The entry must equal the new `issuer` exactly, and any path is part of that match.

```json
{
  "resource": "https://docs.abc123.tunnel.anthropic.com/mcp",
  "authorization_servers": ["https://auth.abc123.tunnel.anthropic.com"]
}
```